A cloud engineer named Adaeze has two policy documents, `bedrock-invoke.json` and `secrets-read.json`, and pods on Amazon EKS that still lack permission to call Amazon Bedrock. In the AWS example for Claude apps gateway (a working example, not a supported production deployment), pods get credentials through IRSA, an IAM role tied to a Kubernetes service account. She turns both documents into managed policies, then creates the namespace and role:

```bash
BEDROCK_POLICY_ARN="$(aws iam create-policy --policy-name claude-gateway-bedrock-invoke \
  --policy-document file://bedrock-invoke.json --query Policy.Arn --output text)"
SECRETS_POLICY_ARN="$(aws iam create-policy --policy-name claude-gateway-secrets-read \
  --policy-document file://secrets-read.json --query Policy.Arn --output text)"

kubectl create namespace claude-gateway
eksctl create iamserviceaccount --cluster <your-cluster> --region "$AWS_REGION" \
  --namespace claude-gateway --name gateway --role-name claude-gateway \
  --attach-policy-arn "$BEDROCK_POLICY_ARN" \
  --attach-policy-arn "$SECRETS_POLICY_ARN" \
  --approve
```

The cluster must already have an IAM OIDC provider. The secrets policy is needed only when the pods read AWS Secrets Manager themselves.